The selection record in Anthropic's claude-for-manufacturing plugin documents which supplier bid a buyer chose. The supplier-bid contract states its limits directly: "A selection record is not a purchase order and not an award notice." Writing one puts nothing into the ERP and sends nothing to the supplier. If the buyer wants an award notice or regret notes, those are drafts like every other supplier email.